# Troubleshooting MCP blocks in Claude beta Messages API requests

These checks apply to requests to POST `/v1/messages` whose `messages` history involves tools from an MCP (Model Context Protocol) server.

## An MCP tool is referenced by a joined name

The server assigns MCP-resolved tools a composed name of the form `{server}_{name}`. A `tool_addition` block, which makes a tool available mid-conversation, cannot point to that name through `tool_reference`. That reference type names a single tool declared in `tools` or defined by an earlier `tool_addition` block. Split the name into its parts instead:

```json
{"type": "mcp_tool_reference", "server_name": "wiki", "name": "fetch_page"}
```

The two values are the `server_name` and `name` found on an `mcp_tool_use` block. To cover the server's entire toolset, use `mcp_toolset_reference` with `server_name` alone.

## A result block is incomplete

An `mcp_tool_result` block needs `type: "mcp_tool_result"` and a `tool_use_id` string. Leaving out `content`, `is_error` or `cache_control` is permitted, as all three are optional. When present, `is_error` is a boolean.

```json
{"type": "mcp_tool_result", "tool_use_id": "<tool use id>", "content": "Page not found", "is_error": true}
```

## Client code expects the result to be text

`content` has two forms: a plain string, or an array that can hold text blocks and image blocks. An image block is an image from an MCP tool's result, sent back from an earlier response. Check that it still has `type: "image"` and its `source`, which holds the media type and base64 data. It may also have `transformations`, an optional setting for what the server applies to the image before the model observes it.